If prompt caching is off, or your provider or gateway doesn't report cache tokens, no response in the Claude Code session reports any, and the status line field `prompt_cache.caching_observed` is `false`. Whether the cached prefix is currently inside its TTL is a separate flag, `prompt_cache.warm`. The two can differ: a last response without cache tokens sets `warm` to `false` although `caching_observed` is `true`. Both need Claude Code v2.1.251 or later.